**We've shipped plenty of WebView apps, but I'm curious how Zoom's Virtual Agent samples deal with links. Does everything open in one place, or is there some routing?**

There is routing. Zoom's Android and iOS samples apply a WebView URL policy that splits URL handling between two destinations: browsing inside the app and the system browser. The virtual-agent skill of the Zoom plugin for Claude (partner-built, in anthropics/knowledge-work-plugins) lists this split as a confirmed pattern after validating zoom/virtual-assistant-android-sample and zoom/virtual-assistant-iOS-sample.

One warning from the same validation bears on link handling. The samples still document the legacy command contract `{"cmd":"openURL","value":"..."}` while marking it deprecated.